**Delivering the secret to a new runner VM**

A new Claude Code self-hosted runner VM needs its secret in `/etc/claude/environment-secret`, with mode 600 and owned by the `claude` user and group. Root pipes it there from a secret manager:

```bash
<secret-command> | install -D -m 600 -o claude -g claude /dev/stdin /etc/claude/environment-secret
```

The VM also needs to resolve the Agent Proxy, a self-hosted public beta feature, which `echo '<proxy-ip> <proxy-host>' >> /etc/hosts` handles. With both done, run `systemctl start claude-runner` a single time. Together these commands form the first-boot step in the Debian or Ubuntu x86-64 example.